Project tag values, the labels that a Claude Enterprise organization sets on claude.ai projects, are attributed by time in the Usage and Cost Analytics API's beta reports by project tag. Each piece of usage counts toward whatever value its project held when that usage occurred. Setting a tag for the first time, changing its value, or removing it leaves all earlier usage under the value it already counted toward.